**Troubleshooting after an update to Claude Code 2.1.335**

Several behaviors of Claude Code, Anthropic's agentic coding tool, changed in version 2.1.335. Each entry pairs a symptom with the change to check.

**Shell commands are blocked in a cloud session.** Cloud sessions now load the plugins and mods in the repository's `.claude/skills`. A hook that reaches out of its plugin's folder with `../` fails there and can block shell commands, so look for that pattern.

**A Bitbucket session reports a different host.** Claude Code treats ssh.bitbucket.org as Bitbucket Cloud. Sessions name bitbucket.org as their source, OpenTelemetry repository attributes report bitbucket.org, and `--teleport` matches those sessions.

**A self-hosted runner's key lacks access to a Bitbucket repository.** The option `--git-ssh-rewrite ssh.bitbucket.org` now also covers bitbucket.org sources, so its key needs access to those repositories. Update runners before users' CLIs update.

**A computer use approval has ended.** Approvals end after 2 hours without computer use. For the clipboard and system shortcuts the period is 30 minutes. Every approval also ends 24 hours after it was given.

**A VS Code session came back in plan mode.** This is the new behavior. Sessions you put in plan mode reopen that way after a reload, a restart or from session history.

**Sessions from the VS Code session list open in a new editor group.** Use the setting `claudeCode.openSessionsInActiveGroup`, added in this release, to open them in the active editor group.